**`max_tokens` truncation: two valid recoveries and one invalid one**

A `max_tokens` stop in an agent loop that uses Claude's advisor tool (beta) leaves a partial assistant turn. The general recovery is to drop that turn from `messages` and retry with a larger `max_tokens`. If the partial turn has no `tool_use` block, a second option exists: keep it and append a new user message so the response continues. What does not work is sending the partial turn back as the final message, since that counts as a prefill, and Claude 4.6 and later models reject prefills.